CDC NIS and Epic Cosmos are the two named origins of the childhood immunization data available through one Claude marketplace plugin. A researcher looking for childhood immunization figures from either CDC NIS or Epic Cosmos will find them among the datasets of PopHIVE Public Health Data, the plugin that connects to PopHIVE's public health dashboards.